**Q: Got a sample prompt for getting a PRD out of Claude Cowork?**

Here is one for a PRD (product requirements document) about a "saved views" problem. It assumes Claude Cowork is pointed at a working folder that contains the team's template, `prd-template.docx`, and an earlier PRD the team trusts, `PRD-bulk-export.docx`:

```
Write a PRD for the saved-views problem. Interview me first about the problem, who hits it, the constraints, and how we'd measure success. Then draft it in prd-template.docx, call out the goals and non-goals, match the depth of PRD-bulk-export.docx, and flag every open question for design review.
```

Replace the problem and the two file names with your own. The prompt works without the Product Management plugin.